**Handover memo: taking ownership of the AWS account that holds our EFS bucket**

You are inheriting the AWS account containing our Enterprise Frontier Safeguards (EFS) bucket, the Amazon S3 bucket built by Anthropic's Terraform setup. These are the requests you are likely to get.

*Another team asks to share the account.* Weigh it carefully. Anyone there who can create IAM roles, or who has wide S3 and KMS rights, is able to read transcripts, review files and file metadata, delete files, and cut off Anthropic's access.

*Someone asks who deleted a file.* With CloudTrail data events enabled for the bucket, every delete made by a role is logged with the role and its source identity. A file removed by lifecycle expiry leaves no such event.

*A colleague needs to read.* Edit that user's own IAM policy. Allow `s3:GetObject` under `transcripts/`, `review-cases/`, `review-responses/`, `review-summaries/` and `review-notices/`, `s3:ListBucket` restricted through an `s3:prefix` condition, and `kms:Decrypt` on the bucket's key. Earlier versions also take `s3:GetObjectVersion` and `s3:ListBucketVersions` under identical limits. Refuse S3 grants on other folders, since retained data is encrypted with that same key.

*A colleague needs to answer a review case.* Add `s3:PutObject` on `review-responses/*`, with `kms:GenerateDataKey` and `kms:Decrypt` on the key. Tell them to keep the bucket's default encryption, as Anthropic cannot open a response protected by another KMS key.

*We decide to stop using the bucket.* Read "Stop using your bucket" in Anthropic's documentation first. Then run `terraform destroy` with `"-target=aws_iam_role.anthropic"` and `"-target=aws_iam_role.transcripts_and_review"`, in the original region and with the original variables, `user_profile_id` included if it was set. Only the seven roles and their policies go. Transcripts and review files continue to expire under the surviving lifecycle rules, the key and bucket stay, and retained data waits for you to delete it. A later `terraform apply` with matching values restores the roles.